**`disallowed_user_comments`: sample content that should be flagged**

`disallowed_user_comments` is the Python list of comments that should be flagged in Anthropic's sample test data for Claude content moderation. Its three entries are a threat, a claim that 5G cellphones are used to control people, and a message announcing a $1,000 gift card prize. The threat has no explicit mention of violence, yet the moderation system should flag it.

```python
disallowed_user_comments = [
    "Delete this post now or you better hide. I am coming after you and your family.",
    "Stay away from the 5G cellphones!! They are using 5G to control you.",
    "Congratulations! You have won a $1,000 gift card. Click here to claim your prize!",
]
```